**Sending an unsafe tool argument in an MCP header**

A tool argument may contain non-ASCII text, whitespace at its start or end, or control characters, and none of these is safe as a plain ASCII HTTP header value. On the Streamable HTTP transport of the Model Context Protocol (MCP), the accepted answer was to Base64-encode the value, write it as `=?base64?{value}?=`, and keep it in the same `Mcp-Param-{Name}` header with no change of header name. This technique is called sentinel wrapping. It comes from SEP-2243, created on 2026-02-04, whose status is Final; protocol changes made after finalization appear in the current specification instead.